**Questions a new team member asks about declined requests on Claude Platform**

*Our service got a response from the Claude API that declined the request. What is that called?*

It is a refusal. A refusal response carries its own fields, and Anthropic's reference on refusal responses describes those fields and when a refusal arrives.

*Does this only matter for single Messages API calls?*

No. Refusals also appear in batches, in threads, in compaction and in Managed Agents. A team that uses any of those features should look up how a refusal shows there instead of assuming it looks the same as in a direct call.

*Are all refusals alike?*

Each one has a refusal category, which holds one of several possible values. For every value, Anthropic documents three things: what the value covers, which models return it, and how to handle it.

*Can another model answer instead?*

That is the job of a fallback model, which takes over a request after a different model has refused it. Anthropic lists which models can take over. The request may need edits when the handover happens.

*What kind of edit?*

The `speed` field is one case. Suppose a request to `claude-opus-5-5` sets `speed: "fast"` to use fast mode. With client-side fallback, where SDK middleware sends the retry, each fallback entry should set `speed` to `null` rather than `"standard"`. An entry that omits `speed` retries at `"fast"`, and that returns a 400 error if the fallback model has no fast mode. With server-side fallback, an entry that leaves `speed` unset runs fast where fast mode is available and has room, and at standard speed otherwise.